**Delete chat reaches one level of cloud sessions**

Delete chat, part of the Claude Compliance API for Claude Enterprise organizations, does extra work on a chat in the unified Claude experience, where a chat can continue in a session in the cloud. It permanently deletes the cloud sessions that were started for that chat. It goes no deeper: if one of those sessions started another session in turn, that further session is left in place. The endpoint needs the `delete:compliance_user_data` scope.